The sector-overview skill, part of Anthropic's anthropics/financial-services repository, reaches Investment Implications at Step 5. It asks where the best risk/reward opportunities are and what thematic bets can be expressed through the sector. It sets out the key debates as bull (optimistic) versus bear (pessimistic) arguments, and lists catalysts that could change the sector narrative. The repository's README states that its agents do not make investment recommendations and that every output is staged for human sign-off.